Rulebook revisions at a board-game publisher touch three places: a desktop layout program, plain text files of card wording, and a shell script that builds proofs. The developer wants Claude to handle all three and is unsure whether every tool declaration looks alike.

They differ. On the Claude API, the computer use tool, which provides screenshots plus mouse and keyboard control, is a toolset declared with a `type` alone. The bash tool and text editor tool, the companions that a model such as `claude-opus-5-6` typically uses alongside it, each take a `type` and a `name`. In Python:

```python
tools=[
    {"type": "computer_toolset_20260801"},
    {"type": "bash_20250124", "name": "bash"},
    {"type": "text_editor_20250728", "name": "str_replace_based_edit_tool"},
]
```

The single toolset entry supplies 17 member tools, including `screenshot`, `left_click`, `type` and `zoom`, so the names appear in Claude's calls instead of in the declaration.